**Is there an `"archived"` status on Managed Agents threads? How do I check whether one was archived?**

There is no such status value. On a session thread object in the Claude API's beta Managed Agents sessions, `status` is limited to `"running"`, `"idle"`, `"rescheduling"` and `"terminated"`. The field to check is `archived_at`. It is a string in date-time format that records when the thread was archived, and it is null for a thread that has not been archived. So a null value means "not archived", and a timestamp tells you both that archiving happened and when. The field is part of the `BetaManagedAgentsSessionThread` object that `POST /v1/sessions/{session_id}/threads/{thread_id}/archive` returns.